**Q: I listed my cheap worker under `predefined_agents`, so every delegated task has to land on it, right?**

Listing the worker isn't enough with the `multiagent_20261001` type in Claude Managed Agents (beta `managed-agents-2026-04-01`). Inline agents (defined by the orchestrator itself) and workflow runs (orchestrator-written programs that the server executes to run many agents) are on by default. With either one left on, the orchestrator could hand work to agents other than your worker, and the split between the expensive and the cheap model is no longer guaranteed. Disable both in the block that you pass to `client.beta.agents.create` in the Python SDK:

```python
multiagent = {
    "type": "multiagent_20261001",
    "subagents": {
        "type": "enabled",
        "inline_agents": {"type": "disabled"},
        "predefined_agents": [{"type": "agent", "id": worker.id}],
    },
    "workflows": {"type": "disabled"},
}
```